**Q: I've been chatting with Claude for a while and I suspect it's just telling me what I want to hear. How do I get it back to straight answers?**

What you suspect is called sycophancy, and Anthropic suggests several ways to steer an AI model such as Claude toward factual answers from your side of the chat. Switch to neutral, fact-seeking language. Prompt explicitly for accuracy or for counterarguments. Rephrase your question, since a sycophantic model may change its answer with the phrasing. You can also start a new conversation; very long conversations are one of the situations where sycophancy is most likely. These tactics help, but none of them is foolproof.